# Decision Guide: When the Typed Builder in the Anthropic Java SDK Doesn't Fit

The builders of the Anthropic Java SDK cover the documented shape of a Claude API request. Several mechanisms handle requests that depart from it, and the right one depends on how the request departs. Some use `JsonValue`, the class in `com.anthropic.core` that represents a JSON value.

| Situation | Mechanism |
|---|---|
| Undocumented header | `putAdditionalHeader("Secret-Header", "42")` on the params builder |
| Undocumented query parameter | `putAdditionalQueryParam("secret_query_param", "42")` on the params builder |
| Undocumented top-level body property | `putAdditionalBodyProperty("secretProperty", JsonValue.from("42"))` on the params builder |
| Undocumented property in a nested class | `putAdditionalProperty()` on the nested builder |
| Documented body parameter, undocumented or unsupported value | A `JsonValue` passed to the parameter's own builder method |
| Enum-like value with no constant | The class's `of()` method |
| Required body parameter to be left out | `JsonMissing.of()` passed to its builder method |

**Is the name new, or only the value?** A new name calls for a `putAdditional` method. For a nested class, that looks like `.metadata(Metadata.builder().putAdditionalProperty("secretProperty", JsonValue.from("42")).build())`, and `_additionalProperties()` on the built nested object returns what was added. A known name with an unusual value keeps its regular method: `.stopSequences(JsonValue.from("STOP"))` puts a string where a list is documented.

**Is it a model name?** `Model` is an enum-like class without a builder or `toBuilder()`. Choose a constant such as `Model.CLAUDE_OPUS_5_6`, and call `of()` when none exists for the value. A `JsonValue` does not work for `model` on a Messages request.

**Must something required be absent?** Leaving it unset makes `build()` throw an `IllegalStateException`. `JsonMissing.of()`, from `com.anthropic.core.JsonMissing`, forces the omission for some required parameters. With `.messages(JsonMissing.of())`, the object builds and `create()` then receives an error from the API.